**Q: Zoom virtual agent, Android WebView. The JS bridge callback never fires. What do I check?**

Check timing and naming. The Android troubleshooting page of the virtual-agent skill in the Zoom plugin, a partner-built Claude plugin in Anthropic's knowledge-work-plugins repository, lists two checks under "Bridge Callback Never Fires".

The first is when the JavaScript bridge gets injected. Injection should run after page load and after the SDK is ready, so both conditions need to be met before it happens.

The second is whether the names agree. The names you use with `addJavascriptInterface` must match the names of the injected handlers. Compare the two sets of names and correct any that differ.